`rbac_groups.members.remove` in the Anthropic Python SDK ends a user's membership in a Claude Enterprise group while the user stays in their organization. It needs `write:rbac_groups`.

```python
client = anthropic.Anthropic()

removed_member = client.beta.organization.rbac_groups.members.remove(
    "user_01AbCdEfGhIjKlMnOpQrSt", rbac_group_id="rbac_group_01UvWxYzAbCdEfGhIjKlMn"
)
```

The Admin API response holds `rbac_group_id`, `user_id` and `type: "rbac_group_member_deleted"`. Note that the user ID is positional here, whereas `members.add` and `members.list` start with the group ID. A user outside the group yields 404, and a `scim` group yields 400.